**Can I see one of Claude's completed edits against the entire file?**

*In VS Code I want the full file around a change that Claude Code already made. Also, chats I open from the session list stopped giving me diff tabs at some point.*

Both were addressed in Claude Code 2.1.336, dated December 3, 2026.

For the first, use Open diff. In the VS Code extension's new look, that release improved Open diff to display a finished edit in the diff editor with the whole file.

For the second, chats opened from the session list went back to opening edits in a diff tab. This depends on space: the diff tab opens where there is room beside the chat. If you are on 2.1.336 or later and no tab appears, check how much room your layout leaves next to the chat.